A localization tool for mobile game studios keeps each studio's credential in an in-memory cache for speed. A scheduled job renews credentials in the database. Right after each renewal, translations fail with a message that says "revoked," and the app marks the studio as gone.

The studio probably hasn't left. The tool bills studios through linked billing, a Claude Platform beta, using each customer's OAuth access token. Refreshing the OAuth tokens revokes the earlier access token, so a request that still carries the cached one gets 401 `authentication_error` from the Claude API. Seeing "revoked" in `error.message` therefore doesn't show, on its own, that the connection between the studio's Claude organization and its user profile has ended.

The cache must be updated on every refresh so the newest token is always sent. Relink only if the profile shows **Unlinked**, no refresh token is held, or refreshing returns `invalid_grant`.